Running Claude on AWS leaves three ways to give it files that outlast a single conversation. A team can go through Claude Platform on AWS, through Amazon Bedrock, or through the entry named Amazon Bedrock (bedrock-runtime). Whichever it picks, requests use the Messages API and all Claude models are supported. The capability being enabled is the memory tool, a client-side tool in which Claude requests file operations and the team's own code runs them.